Priya builds a web service and spends much of her day in Claude Code. She keeps switching to other windows, copying text out of outside tools, and pasting it back into her session so Claude can see it. She wonders whether she has to install some separate bridge program first.

She does not need a separate client, because Claude Code already has an MCP client built in. MCP stands for Model Context Protocol, and it is how Claude Code talks to MCP servers, which are programs that extend what Claude can do. Since the client side is already part of Claude Code, Priya's job is to pick the servers that match her tools and connect them. She registers each one with the `claude mcp add` command, and each connected server widens Claude Code's functionality and shapes it around her development workflow.